Someone who has a list of items and wants each one printed as a barcode label showing its name and price can use a Claude plugin built for that job. Three ways of printing are supported: Avery sheets, plain paper and a label printer. The plugin that does this is called Barcode Generator, and it appears on the Claude marketplace under the address claude.com/marketplace/plugins/barcode-generator, where it can be added to Claude.